**The three `status` values and which one leaves a call open**

`status` on a `tool_result` block in the Claude Messages API takes `running`, `completed` or `failed`. Only `running` makes the tool call async, meaning that the call accepts late results: further `tool_result` blocks sent afterward with the same `tool_use_id`. The other two values end the call. A first result that has no `status` is final as well, and the wording of its `content` doesn't change that.

```json
{ "type": "tool_result", "tool_use_id": "toolu_01", "status": "running", "content": "Tests are still running. Job ID: run_88." }
```